**We use Claude Code workflows on Vertex. Did 2.1.277 change anything about the prompts behind the scenes for cloud providers?**

Two things changed in Claude Code 2.1.277 for Bedrock, Vertex and Foundry.

The first concerns workflow scripts. When a script computes a prompt for `agent()`, that prompt now reaches the subagent framed as script-authored text. The framing keeps the safety classifier from reading those prompts as if the user had written them.

The second concerns the Bash sandbox. Its instructions on those three providers switched to the first-party wording, which presents the sandbox as the boundary of what the task was given.